**Q: I write gameplay code, and our codebase is big. A coworker told me Epic had to spell out every step for Claude Sonnet 5.5 to get results. Is that true?**

No, Epic reported the opposite. In its testimonial on Anthropic's Claude Platform page, Epic said Claude Sonnet 5.5 "delivered with less prescriptive prompting," meaning prompts that dictate less about how the work should be done. On the question of scale, Epic said the model managed tens of thousands of lines of code for gameplay system architecture, handled multi-hour tasks, and "kept responses snappy." These observations come from what Epic described as its early testing of Sonnet 5.5.